After adding a connector such as Slack, document storage or scheduled-tasks, a user of Anthropic's `ai-governance-legal` plugin does not need to repeat the whole setup interview to get it recognized. A re-scan of available MCP connectors can update just the `## Available integrations` table in the team's practice profile. The way to request that re-scan is the `--check-integrations` flag of the `cold-start-interview` skill, typed as `/ai-governance-legal:cold-start-interview --check-integrations`.